**I thought the Billing page in the Claude for Government tenant admin portal handled seat allocation as well as spending limits. Am I mixing things up?**

Those jobs live on two separate pages. The **Seats** page is where a tenant administrator distributes the seats in each billing account's pool to the organizations that the account funds. The **Billing** page shows each billing account's balance and lets you set spend caps, which limit how much each organization can draw from that account. To give an organization more seats, use **Seats**, and to restrict what it can spend, use **Billing**. Note that the **Billing** tab appears in the navigation only when it is available to your tenant.